Quarterly records reach Claude's Excel Skill (`xlsx`) as indented JSON written straight into the prompt text, in the pipeline of the Claude Cookbook's financial applications notebook (October 15, 2025). Only the fields the spreadsheet needs are kept, which are `quarter`, `revenue`, `gross_margin`, `customer_count` and `churn_rate`. The Python technique is a filtered comprehension serialized by `json.dumps` with `indent=2` and interpolated through an f-string, equivalent to this:

```python
fields = ["quarter", "revenue", "gross_margin", "customer_count", "churn_rate"]
rows = [{k: v for k, v in q.items() if k in fields} for q in quarterly_metrics["quarters"]]
prompt = f"""Create a table with these quarterly metrics for 2024:
{json.dumps(rows, indent=2)}"""
```